**`X-Claude-Code-Ide-Authorization` and the lock file (Claude Code JetBrains plugin)**

`X-Claude-Code-Ide-Authorization` is the header in which the Claude Code CLI must present an auth token to connect to `ide`, the local MCP server run by the JetBrains plugin. Each IDE start generates a fresh random token and writes it to a lock file:

```text
~/.claude/ide/<port>.lock
```

If the `CLAUDE_CONFIG_DIR` environment variable is set, the lock file is written to `$CLAUDE_CONFIG_DIR/ide/` instead.